**I've always relied on the tool runner to turn exceptions into tool results. Is there one it lets escape?**

Yes, `ToolsetUsageError`. For the browser toolset in the Python and TypeScript SDKs (beta), this error stops the run, and Claude is shown nothing. The SDK raises it in four situations:

- a configuration error
- a misuse of the SDK during a call
- a call made after `close`
- any exception from `_browser_state` (`browserState` in TypeScript), the driver's state report method

The tool runner doesn't catch it. Neither does `tool_result` (`toolResult` in TypeScript), which you call in a manual loop. It propagates to the code that called them, so that's where you would handle it.